**Q: The road trip planner's planner agent depends on its reviewer, so I assume `ant apply` works out that the reviewer has to exist first?**

Correct. The planner's roster names the reviewer's file, so `ant apply` creates the reviewer first and pins the planner to the reviewer's version.

In this Claude Managed Agents quickstart, `setup.sh` runs the `ant` CLI's `ant apply` command on four files:

- `agents/roadtrip-planner.md`, the planner
- `agents/plan-reviewer.md`, the reviewer
- `environments/roadtrip-planner.yaml`, the environment
- `vaults/roadtrip-planner.yaml`, the vault

The two agent files are Markdown with a simple division of labor: the frontmatter is the agent's configuration, and the prose below it is the system prompt.